**Q: Scheduled tasks is on in our org after the unified HIPAA rollout. How do we get old tasks cleaned up?**

Ask your developers to do it, and ask right away. With the **Scheduled tasks** toggle on under the unified HIPAA configuration (a Claude Enterprise organization setting), each developer should review their cloud scheduled tasks and pause or delete the ones they no longer want.

The request has to go to everyone because a developer can see only the tasks that are their own. The tasks are also visible only while the **Scheduled tasks** toggle is on, so the review can't happen with it switched off. For anyone reviewing on the web, the task list additionally requires **Cloud sessions** to be on.